Watching a Claude Managed Agents session live from PHP takes three steps: open an SSE (server-sent events) stream for the session, read it with `foreach ($stream as $event)`, and call `$stream->close()` after leaving the loop. The opening step is handled by the beta method `$client->beta->sessions->events->streamStream()`, which receives the session ID and, in `requestOptions`, a streaming Guzzle client.

```php
$stream = $client->beta->sessions->events->streamStream(
    $session->id,
    requestOptions: ['transporter' => new GuzzleHttp\Client(['stream' => true])],
);
foreach ($stream as $event) {
    echo "{$event->type}\n";
    // break here when the session has finished
}
$stream->close();
```